After pulling a newer version of a Zoom Team Chat demo, Devon, a front-end developer at a design agency, sees the channel list stay empty. The browser's network tab shows a `404` on requests under `/team-chat/api/channel/*`.

The Team Chat troubleshooting guide in the partner-built Zoom plugin for Claude (anthropics/knowledge-work-plugins) attributes this `404` to a route mismatch between the old and new demo structure.

Its fix has two parts. New pages should use these routes:

- `/team-chat/user-demo`
- `/team-chat/bot-demo`

If older UI still calls the earlier paths, the backend should keep them as compatibility routes:

- `/api/channel/list`
- `/api/channel/messages`
- `/api/channel/message`

Devon checks which paths the pages request, uses the two demo routes for new pages, and asks the backend developer to keep the three compatibility routes for as long as older UI calls them.